**The tres-onboarding Skill: What It Is and How It Is Built**

The TRES Finance plugin for Claude Code is described in its README as the official TRES Finance plugin for blockchain accounting workflows, ledger management and transaction analysis. It is published in the anthropics/claude-plugins-community repository on GitHub. The plugin is organized as a set of skills, each kept in its own folder, and a skill's instructions for Claude are written in a file named SKILL.md. One of these skills, tres-onboarding, orchestrates the end-to-end onboarding of a new entity, customer or account into TRES Finance.

The onboarding runs as eight steps in a fixed order:

1. Upload wallets
2. Data collection (commit)
3. Validate balances
4. Reconciliation
5. Cost basis
6. Export unidentified addresses
7. Import contacts
8. Rollup rules

None of the low-level logic for these steps lives in tres-onboarding itself. The skill compares its role to that of a conductor, which keeps the onboarding moving forward while each sub-skill, the dedicated skill for one step, handles the details. At every step it tells Claude to invoke the matching sub-skill by name, read that sub-skill's SKILL.md and follow the instructions found there. The work left for Claude at the orchestration level is to move smoothly from one step to the next and to keep the user oriented.

Since the skill delegates all of its detailed work, it depends on other components being present. Its compatibility field states the requirement:

```yaml
compatibility: "Requires TRES Finance MCP connector and all sub-skills listed below"
```

A complete onboarding therefore needs both the TRES Finance MCP connector and every sub-skill that tres-onboarding invokes.